A pull request that touches prompt assembly can look correct and still stop a Claude API loop from caching. The evidence is in the response usage: a healthy warmed-up loop writes about one turn's worth of tokens to the cache and reads far more from cache than it sends as regular input. If not, hunt for a cache-breaker, unless the input is mostly unique per request or the misses come from concurrent batch processing; those cases are not breakers and cannot be fixed. The fields to compare are `cache_creation_input_tokens`, `cache_read_input_tokens` and `input_tokens`.